**Q: I opened the Claude for Government Admin Console and there's an error under a number I saved ages ago. It also wouldn't take `1e3` for seats. Did something break for our members?**

Nothing broke for them. Both behaviors came from a breaking change in Claude for Government release 2026.11.10.1. The Admin Console began accepting only plain numbers in settings, seats, and seat tiers, so you type `1000` instead of `1e3`. It also began showing an error under any number that is out of range, including a number saved earlier. An error on a saved number changes nothing for members. It only tells you that the value falls outside the range the Admin Console accepts.